# How to give a Claude Fable 5 agent a memory across runs

Claude Fable 5 does particularly well when it can write down lessons from one run and consult them in later runs. No elaborate storage is needed, since a Markdown file the model can write to is enough. The setup has three steps.

**1. Provide the location and the rules for notes.** Tell the model how to keep its notes useful:

```text
Store one lesson per file with a one-line summary at the top. Record corrections and confirmed approaches alike, including why they mattered. Don't save what the repo or chat history already records; update an existing note rather than creating a duplicate; delete notes that turn out to be wrong.
```

Both kinds of lesson go in: things that had to be corrected, and approaches that were confirmed to work. Each note carries the reason it mattered.

**2. Seed it from history.** If earlier sessions exist, have Claude Fable 5 mine them. Replace `[X]` with the name of your notes location:

```text
Reflect on the previous sessions we've had together. Use subagents to identify core themes and lessons, and store them in [X]. Make sure you know to reference [X] for future use.
```

Subagents are helper agents that the main agent delegates work to. Here they find the recurring themes.

**3. State the purpose of each new task.** Claude Fable 5 tends to perform better when a prompt says why a request is being made, because it can then link the task to relevant information instead of working out the intent by itself. This matters especially for long-running agents that draw on several workstreams. Use this shape:

```text
I'm working on [the larger task] for [who it's for]. They need [what the output enables]. With that in mind: [request].
```